A forum moderation tool on Claude Sonnet 4 uses two tricks. It begins the model's reply with `{` to get JSON, and with `Label:` to get a one-word verdict without chatter. Both are prefills, partial assistant turns at the end of the conversation, and Claude Sonnet 5.6 rejects them with a 400 error.

Each purpose has its own substitute on Claude Sonnet 5.6. Where the prefill shaped the output format, use structured outputs, and update the schema keywords and response handling to go with them. Sorting posts into categories is classification, so a tool with an enum field listing values such as `spam`, `abuse` and `ok` is an alternative to structured outputs. Where the prefill only suppressed an introduction before the answer, the system prompt can simply request a direct answer.